Getting a slide deck, a spreadsheet of calculations and a cited source list for a market estimate does not require the user to work out the method. The user says which market to size and names the files to produce, for example PowerPoint, Excel and Markdown. Claude then handles the methodology and puts the completed files on the user's computer, using the open Claude Desktop app when the task began there. The Claude workspace that does this is Claude Cowork.